**RFC 9728 protected resource metadata and Claude's fallback**

Protected resource metadata, defined in RFC 9728, is the discovery document that Claude reads from an MCP (Model Context Protocol) server to learn which authorization server handles sign-in for a connector. If Claude can't read this document, it falls back to treating the MCP server's own origin as the authorization server. The browser is then sent to `/authorize` on the MCP server's host, and sign-in fails there because the server has no such sign-in page.